The demo impressed the operations manager of a pet supply store, until she typed a real customer number and got nothing useful back. Her developer had copied the Claude Cookbook customer service agent recipe (Python, Claude API, published April 3, 2024) unchanged.

That recipe runs on simulated data. It knows only customers C1 and C2 and orders O1 and O2, and `get_customer_info` returns "Customer not found" for anything else. It suggests two extensions. One is integrating the tools with an actual customer database and order management system, by replacing the bodies of `get_customer_info`, `get_order_details` and `cancel_order`. The other is adding more tools for a wider range of customer service tasks. In the recipe's structure, each tool has a definition in the `tools` list and a branch in this dispatcher:

```python
def process_tool_call(tool_name, tool_input):
    if tool_name == "get_customer_info":
        return get_customer_info(tool_input["customer_id"])
    elif tool_name == "get_order_details":
        return get_order_details(tool_input["order_id"])
    elif tool_name == "cancel_order":
        return cancel_order(tool_input["order_id"])
```